A researcher with about 3 hours to spend on learning an AI-fluent way of working can take a structured, 40-lesson program on Claude Academy. Finishing it earns no completion badge, so it does not suit someone whose goal is a badge. The program, which carries a beta label, is called AI Fluency for Scientists (beta).